Priya maintains an open-source database server that speaks the Model Context Protocol (MCP), and she wants to propose a protocol change. She has been studying how servers and clients are supposed to be built, and she assumes that reviewers will judge her idea by that guidance.

The yardstick she needs is the MCP design principles. They guide how protocol proposals are evaluated, how tradeoffs are weighed and how MCP evolves. They apply to Specification Enhancement Proposals (SEPs) and also to extensions, so they govern her idea in either form. What she had been reading, the specification's architectural design principles, is a distinct set that describes how servers and clients are built. Priya keeps the architectural principles for her server code and checks her proposal against the MCP design principles before submitting it.